Before placing a proxy between a self-hosted Claude Managed Agents server and its provider, confirm that the proxy accepts `metadata.user_id`. A rejection by the proxy or the provider fails all model calls, and the server can't be told to omit the field. This holds for `anthropic`, `foundry`, and `gateway` with `format: anthropic-messages`. You can control the value: `cma-server` goes out unless you supply a single identifier, which is also printed in the startup log, through `inference.metadata.user_id` or `CMA_INFERENCE__METADATA__USER_ID`.